**I've been using the claude-for-legal law-student plugin for a while and only one piece of my profile is out of date. Redoing the interview means answering everything from scratch again, right?**

No. The law-student plugin in Anthropic's claude-for-legal repository lets you re-interview a single part of your practice profile, the configuration file that its setup interview writes about you. Add the part you want after the `--redo` flag:

```
/law-student:cold-start-interview --redo <section>
```

Here `<section>` is a placeholder for the part to revisit. Running `--redo` with nothing after it is the full re-interview. You can also skip the interview and edit the config file directly. It is a plain text file at `~/.claude/plugins/config/claude-for-legal/law-student/CLAUDE.md`.